# Code review: a Claude Code plugin before its first install

An author submitted a Claude Code plugin named `docs-kit`, tested only by loading its source directory with `claude --plugin-dir`. These are the files under review:

```text
docs-kit/.claude-plugin/plugin.json
docs-kit/.claude-plugin/skills/summarize/SKILL.md
shared-utils/format.sh
```

**Comment 1: the skills folder is in the wrong place.** The `.claude-plugin/` directory is for `plugin.json` alone, and Claude Code doesn't scan a `skills/` directory placed inside it. The plugin would appear under **Installed** in `/plugin` without any error while typing `/` offered none of its skills. Move the folder to `docs-kit/skills/`, the plugin root, which is also where a `commands/` directory belongs, and then run `/reload-plugins`.

**Comment 2: the manifest points at a file.** After the move, the `skills` entry in `plugin.json` should name the `summarize` directory, not the `SKILL.md` inside it. A skill is a directory that contains `SKILL.md`, and an entry aimed at the file is reported as `path is a file; skills entries must be directories containing SKILL.md`.

**Comment 3: a leftover template line.** The skill still carries this line:

```text
disable-model-invocation: true
```

It comes from the template skill in the "Create your first plugin" guide. With it in place, Claude won't invoke the skill on its own. The author wants plain requests to trigger the skill, so the line has to go.

**Comment 4: a path leaves the plugin.** The plugin refers to `../shared-utils`. That resolves from the source directory, but installation copies the plugin into Claude Code's cache and loads it from the copy, where the path points at nothing. Either move `shared-utils` inside `docs-kit/` or reference it through a symlink inside the plugin directory.